**Q: I assumed that applying a drawing's general tolerance note to a dimension with no callout of its own would count as guessing, so the claude-for-manufacturing intake skill would leave it blank. Am I right?**

No. The intake form contract in Anthropic's claude-for-manufacturing plugin, which `customer-inquiry-intake` emits for `quote-build`, has a specific value for this case. Each spec entry records a `reading_basis`, meaning how its value got onto the form, and `general_note` marks a tolerance taken from the drawing's general tolerance note and applied to the feature. The contract says of this: "That is reading, not inferring". It attaches one condition. The entry's `source_ref`, its pointer back into the customer's package, must cite the general note as well as the feature. What the contract forbids is a tolerance worked out from the feature type or from what is typical.